Revoking Claude Desktop at https://myaccount.google.com/connections, the Google Account page for third-party connections, signs a user out of the app. Once Claude Desktop notices that the token has been revoked, it displays **Sign in again**. This sign-out method is for Claude Desktop on 3P deployments on Google Cloud's Agent Platform that authenticate users through in-app Google sign-in.